**Slash-command skills not counted**

*People run our skill by typing `/skill-name` constantly. Skill usage in the Claude Enterprise Analytics API is tiny. We use customer-managed encryption keys, if that matters.*

It does matter. With customer-managed encryption keys, Anthropic omits some Claude Code and Cowork details from usage analytics to protect your data. One consequence is that a skill a user starts in Claude Code or Cowork by typing a slash command, such as `/skill-name`, is not counted. The omission applies to skill usage and to the Cowork skill counts in user activity.

Skills that Claude invokes without a slash command are still counted, which explains why you can see a small nonzero figure. Don't treat these counts as a measure of actual use.